**An archived service account does not appear among workspace members**

Once a service account is archived, its membership no longer shows in the Claude API's listing of a workspace's service accounts. Anyone counting or reviewing members from that listing will see no entry for such an account on any page. The filtering is part of the beta endpoint List Service Account Workspace Members, called with `GET /v1/organizations/workspaces/{workspace_id}/service_accounts`.